**Briefing for a sales team: questions about the ZoomInfo plugin for Claude**

*How much data does the plugin reach?*
The plugin's marketplace listing says that it connects Claude to verified intelligence on 100M+ companies and 600M+ contacts. It presents GTM AI as the agent-native interface to ZoomInfo, where GTM means go-to-market, and says that one prompt is enough to run real go-to-market work.

*Can our own records be part of the research?*
They can, through the plugin's deep research tools. These blend ZoomInfo data with a user's own CRM (customer relationship management system), conversation history and other high-value data sources.

*Does a seller have to pick the tools?*
The listing's instruction is to describe the desired GTM outcome, after which Claude chooses the skill and tools that fit best. A skill here is a pre-built chain of ZoomInfo tools. A seller who wants prospects could use the sample prompt "Build a list of VPs of Engineering at Series B startups in NYC with 50-200 employees." Someone looking for similar accounts could write "Find companies like Snowflake and rank the best-fit accounts." For estimating a total addressable market (TAM), the sample is "Size the TAM for mid-market fintech in North America."

*Where does it run, and what does setup involve?*
Claude Code and Claude Cowork both support the plugin, and a ZoomInfo account is required. Setup consists of connecting to the hosted ZoomInfo MCP (Model Context Protocol) server and signing in through the browser, with no developer app to set up.